An organization's security controls, along with their current results, are available from Anthropic's Compliance API through the operation "Get an organization's security posture". Its effective settings come from a neighboring operation, "Get effective organization settings". Each request names the organization with `{organization_id}` in the URL and uses the GET method:

```http
# security controls and their current results
GET /v1/compliance/organizations/{organization_id}/security_posture

# effective settings
GET /v1/compliance/organizations/{organization_id}/settings
```